Three platforms list prompt caching for Claude under both the Messages API (Available) and Managed Agents (Beta). A developer who plans to use cached prefixes in ordinary message requests and in agent sessions can check whether the deployment is one of them. The three are the Claude API, Claude Platform on AWS, and Claude Models on Google Cloud (Anthropic managed).